Out of six `thinking` blocks from a Claude Haiku 5.5 conversation, resending the second through the fifth in their original order is accepted by the Claude API, because only the ends were trimmed. Resending the first, second, fifth and sixth is not: the fifth comes after a gap and fails. Swapping two blocks causes a failure too. This is the contiguous-window rule of preserved thinking, under which the kept blocks must be an unbroken run of the original sequence.